**Worked example: from saved storage to a project ready for EFS enrollment**

A platform serves Claude to end customers from Google Cloud project number `123456789012` through the US multi-region endpoint. It is setting up Enterprise Frontier Safeguards (EFS), which is in beta (Preview on Google Cloud), and chose not to create its own encryption key.

Signed in with admin access, an engineer uses the Python SDK to call the data controls API and name the bucket for the `us` region. With no key, the `cmek` argument is absent. A platform with a key would add `cmek={"type": "enabled", "external_key_ids": {"us": "ekey_..."}}`.

```python
import anthropic

client = anthropic.Anthropic()

controls = client.beta.organization.providers.google.projects.data_controls.update(
    "123456789012",
    storage={
        "type": "enabled",
        "buckets": {
            "us": {
                "project_number": "BUCKET_PROJECT_NUMBER",
                "bucket_name": "YOUR_BUCKET_US",
            },
        },
    },
)
```

Once `data_controls.retrieve` shows the bucket as `active`, the engineer turns to Google's data retention and data sharing settings. Both have to be off for Claude models in each linked project, since otherwise Anthropic can retain that project's requests outside the bucket. A new project begins with both off and needs no action. This project is older and has data sharing on for one model at the US endpoint. The company does not use the Cyber Verification Program; if it did, it would consult its Anthropic account team before touching either setting.

One request disables both settings for that model:

```bash
curl "https://aiplatform.us.rep.googleapis.com/v1beta1/projects/PROJECT_ID/locations/us/publishers/anthropic/models/MODEL:setPublisherModelConfig" \
  -H "Authorization: Bearer $(gcloud auth print-access-token)" \
  -H "content-type: application/json" \
  -d '{
    "publisherModelConfig": {
      "claudeFeatureConfig": {"advancedAiEnabled": false},
      "dataSharingEnabledProvider": "MODEL_PROVIDER_UNSPECIFIED"
    },
    "updateMask": "claudeFeatureConfig.advancedAiEnabled,dataSharingEnabledProvider"
  }'
```

Any other project, model, or endpoint with either setting on would need its own run, using that endpoint's host and location.